**Worked example: three messages, a crash and a late arrival**

This hypothetical sequence applies the event inbox practices in Anthropic's November 13, 2026 guide "Building always-on agents." The inbox is a durable list of events, the handler writes to it, and the worker reads from it. A run is one period of work in which the agent receives an event, completes its task and saves information about what happened. It takes place inside a session, the transcript of messages and tool calls.

**Three messages arrive.** A user replies to the agent with three messages in a row. The handler writes the events to the inbox and wakes the worker.

**The worker starts a run.** It first pulls the latest events, because the inbox is the source of truth. Finding all three pending, it batches them into a single run so that the agent replies only once. A user's reply continues earlier work, so the run resumes an existing session. Any event that does not continue earlier work would start a new session.

**The worker dies mid-run.** Events are marked done only after a run finishes, so a new worker can pick up the same events and retry.

**A fourth event arrives during the retry.** No second worker starts, since an inbox should have only one active worker at a time. That rule keeps two runs from duplicating work or overwriting each other. The new event can be pushed to the next run, folded into the current one, or handled by interrupting and restarting.

**The run finishes.** The worker, which passed the events to the agent loop and waited, marks them done. The agent goes back to sleep.